An IT generalist at a publishing house has created a "Claude" app in Okta and reached a screen with four settings she would rather not guess at. This is the **Configure SAML** tab of Okta single sign-on (SSO) for Claude, which applies to Team plans, Enterprise plans, and Console organizations with a parent organization. SAML 2.0 is the recommended SSO method.

Two of the values are copied from the WorkOS setup flow in Claude's Identity and access settings, and two are fixed choices:

- **Single sign-on URL (ACS URL):** from the WorkOS setup flow
- **Audience URI (Entity ID):** from the WorkOS setup flow
- **Name ID format:** EmailAddress
- **Application username:** Email

Her company is on a Team plan, so she finds the flow at claude.ai/admin-settings/identity. A Console organization would use platform.claude.com/settings/identity.